**Capping every session that a deployment starts**

A scheduled deployment on Claude Managed Agents (beta) starts sessions without you creating each one, and each of those sessions can have a spending limit. The limit is counted per session at public list prices. A session that hits it pauses, as do its threads, though in-flight requests may finish and have their tool calls executed, so the total can overshoot. Set on the deployment, this limit is the deployment budget; set on an individual session at creation, it is the session budget.